**How to plan capacity and cost for a Claude Fable workload**

These steps size a Messages API workload using three per-minute limits: requests (RPM), input tokens (ITPM), and output tokens (OTPM).

1. **Find the row.** Claude Fable 5.2 has a row to itself, while Fable 5.1 and Fable 5 share a second one. Neither covers Claude Mythos 5.2, Mythos 5.1, or Mythos 5, which share a separate set of limits.
2. **Read the usage tier.** Each Fable row allows 4,000 RPM, 500,000 ITPM, and 100,000 OTPM on Start. Build raises that to 10,000 RPM, 1,500,000 ITPM, and 300,000 OTPM. Scale gives 13,000 RPM, 4,000,000 ITPM, and 800,000 OTPM.
3. **Compare other families.** Every Claude Opus, Sonnet, and Haiku row has larger token allowances: ITPM and OTPM of 2,000,000 and 400,000 on Start, 5,000,000 and 1,000,000 on Build, and 10,000,000 and 2,000,000 on Scale.
4. **Count all geographies together.** Rate limits span every `inference_geo` value, so `"us"` and `"global"` requests add up in one pool. The Java and PHP SDKs call the parameter `inferenceGeo`, and C# and Go call it `InferenceGeo`.
5. **Escalate if Scale falls short.** Contact sales through the Rate limits page of the Claude Console. Organizations on Claude Models on Google Cloud (Anthropic managed) or Claude Platform on AWS use **Request higher limits** there, if it appears.
6. **Bound the monthly cost.** Open platform.claude.com/spending/spend-limits, choose **Set limit** or **Adjust limit** beside **Monthly spend limit**, and type an amount. It cannot go above the current tier's spend cap.